**Unverified connector calls in the rfq-to-quote design step**

The design-step reference of the `rfq-to-quote` skill, in Anthropic's Claude for Manufacturing plugin, flags two sets of CAD operations as untested. For Path B, which adapts a different part's model, it says the open, save-as-new and untouched-check calls have not been run through the connector; this must be said at Gate 3, the estimator's review, whenever Path B ran. For Path C1, which imports a STEP file, it calls STEP import through the connector unverified because it has never been run in the repo, and requires saying so on the line every time.